**Salesforce search endpoints (salesforce-api skill, claude-tag-plugins)**

The Salesforce API reference in the `salesforce-api` skill of Anthropic's claude-tag-plugins repository lists four search endpoints. `GET /search` runs raw SOSL, Salesforce's `FIND`-based search language, passed in the `q` parameter. `GET /parameterizedSearch` is a simpler form driven by parameters. `GET /search/scopeOrder` returns the user's pinned or frequently used objects, which make useful defaults for search scope. `GET /search/suggestions` gives typeahead-style suggestions and takes `q` and `sobject`.

The parameters of `GET /parameterizedSearch` are:

```
q                 keyword
sobject           repeatable
{Object}.fields
{Object}.where
{Object}.limit
in                ALL / NAME / EMAIL / PHONE / SIDEBAR
overallLimit
defaultLimit
```